Proceed, block, or wait for approval: an always-on agent has to make that choice for every tool call, while it holds the user's access and works with nobody supervising. A credential store, auto mode, and deferred tool calls are the components involved, and other agents use the same three. Together they form the permissions primitive, which William Hu's Anthropic guide "Building always-on agents" identifies as the area of greatest risk for this kind of agent.